A freelance marketing consultant is building a prospect list for a client. She wants to see the cost before she spends anything, and she would rather describe what she needs in ordinary sentences.

The Enrichley plugin for Claude, which finds and enriches B2B (business-to-business) leads, is operated entirely in plain language. Previews within her free allowance are free, and so are quotes. Before any paid search or enrichment run, she reviews the quantity and the maximum credits, then confirms. When the work is complete, she downloads the prospect list from Enrichley.

One action works differently. Standalone single-email validation, which checks one existing address, costs 1 credit per check without a separate quote or confirmation.